A university security lab, verified for Claude Mythos 5.2, is writing a grant budget for classifying a large collection of captured scripts. The student developer estimates 50 million input tokens and 5 million output tokens and needs one number for the form.

Base pricing for Claude Mythos 5.2 is $8 per million input tokens and $40 per million output tokens:

```
input:  50 x $8  = $400
output:  5 x $40 = $200
total            = $600
```

Nobody watches these results arrive, so the job suits the Batch API, which discounts both input and output by 50%. The rates become $4 and $20 per million tokens, and the total falls to $300. Each output token costs five times as much as an input token either way, so asking for short labels helps the budget too.